**Decision guide: which part of the Allium plugin fits the question?**

The Allium plugin for Claude offers several ways to handle a question about blockchain data. The descriptions in its marketplace listing sort them by what is being asked.

**Is the question about Allium itself?**
The docs-expert agent is the match. It covers what data exists, which table holds it, what a column means, which product to use, what chains are covered, and how the APIs behave. "Which table holds this data?" is a docs-expert question, because it concerns Allium's own layout.

**Is it a blockchain data question to be answered with SQL?**
The `/allium-query` command exists for this. It takes a blockchain data question and answers it with SQL against Allium.

**Does the SQL go beyond a single-table lookup?**
That is the threshold for the sql-expert agent, which writes, debugs or optimizes SQL against Allium's blockchain data. Its examples include joins, CTEs (common table expressions, the named subqueries of SQL), window functions, multi-chain logic and USD pricing. A broken or slow query also falls to this agent, since debugging and optimizing are part of its role.

**Must the answer be defensible?**
When a one-off lookup is not enough and the task needs a defensible analytical answer, allium-investigation applies. This component investigates a question about an onchain entity, a protocol, a market or a wallet, using Allium.

In short form, docs-expert explains Allium, `/allium-query` answers a data question with SQL, sql-expert handles the harder SQL, and allium-investigation takes on the questions that call for analysis.